Automatic caching, enabled by one top-level `cache_control` field in a Claude Messages API request, places the cache breakpoint on the last block. In a pre-warm request, the `max_tokens: 0` call that loads the prompt cache before users arrive, that last block is the placeholder user message. For this reason pre-warming uses an explicit cache breakpoint and not automatic caching.